The Files API splits its errors in two when code in a `limited` cloud sandbox calls it with a key owned by another organization rather than the session's. File uploads and file downloads return 404. All other Files API requests return 403. This restriction belongs to Claude Managed Agents, in beta under the header `managed-agents-2026-04-01`, and it reaches sandboxes in stages from December 14, 2026, so such calls should be moved even while they work.